A front-end lead named Tomás is deciding whether an add-on for his team's coding agent covers enough ground. His developers handle everything from page layout to sign-up forms, and he wants numbers before he recommends anything.

The Modern Web Guidance plugin in the Claude marketplace gives two counts. It covers 102 modern web features, grouped into three areas: CSS & Layout, HTML & DOM, and JavaScript & APIs. Alongside those, it includes 129 real-world developer use cases, which span accessibility, forms, performance, and UI components. Tomás can map his team's work onto both lists: layout tasks fall under CSS & Layout among the 102 features, while the sign-up forms match the forms category among the 129 use cases.